Printing Claude's reply in TypeScript takes a loop and a check rather than a direct `response.content[0].text`, which TypeScript rejects. Testing `block.type === "text"` narrows the block so that `.text` becomes accessible. The check is needed because the Claude API SDK types the result of `client.messages.create` with a `content` array of a discriminated union, `ContentBlock[]`.

```typescript
let reply = "";
for (const block of response.content) {
  if (block.type === "text") reply += block.text;
}
```